**Reaching an unlisted server by way of the API**

Data from a sandbox can end up on a server that the sandbox itself can't contact. Some Claude API features, such as the MCP connector, contact other servers, and code in a self-hosted Claude Managed Agents (beta) sandbox can use them with a Developer API key it brings along. Host limits in the `cma-sandboxes` Helm chart say nothing about what is sent to a permitted host, so the route stays open through `api.anthropic.com`.